A wrong reference to a regulation and a slanted account of one party's argument are different defects in a summary that Claude writes of a legal document. The incorrect reference, like incorrect terminology or a mistaken mention of a statute or case, fails the test called legal precision, which demands alignment with legal standards. The slanted account fails the test called bias and fairness, which asks for an even-handed depiction of arguments and positions.